A cloud architect works for a logistics company that runs its systems on Amazon's cloud. Her team plans to build AI agents, and she has been asked which recent options Anthropic offers there. Two were presented in an article dated Dec 2, 2026, titled "New ways to build with Claude on AWS". One is Claude Managed Agents for Amazon Bedrock, and the other is Claude via AWS AI Factories. Anthropic says that these offerings give customers more choice in two matters: how they build agents and where they deploy Claude. Her planning note can list both names exactly as Anthropic gives them, date them to the Dec 2, 2026 article, and mark the statement about greater choice as Anthropic's own claim.